One hundred requests a minute is the Canva limit that Claude quotes to the owner of Okonkwo Mechanical, a sample HVAC company, before generating designs for its July posts. The rows of the content calendar do not all run together: each row is generated on its own, and a 30-second gap comes before the next one starts. Both the limit and the pacing are given in `okonkwo-campaign.md`, a worked example for the social-content-engine skill in Anthropic's small-business plugin.